**The delete printed `deleted` but never returned**

A terminal can sit without a prompt after you delete a self-hosted Claude Managed Agents sandbox pod on Kubernetes and `kubectl` has printed `deleted`. Interrupting doesn't undo the delete, so press Ctrl+C. The pod's name is already known from your shell variables, `POD` for the pod and `SANDBOX` as the fallback, so go straight to killing its processes:

```bash
kubectl -n cma exec "${POD:-$SANDBOX}" -c worker -- \
  /bin/sh -c 'kill -KILL -1'
```

This is the third step of the `Terminating` pod procedure, and the remaining steps of that procedure follow from there.